`mcp_server_url` on a vault credential, managed in the Anthropic Terraform provider (in beta) as `anthropic_beta_vault_credential`, ties the credential to an agent's MCP server. The Claude API makes that match by URL alone, so the value must be the same URL as the one in the agent's `mcp_servers` entry.

```hcl
# Inside anthropic_beta_vault_credential
mcp_server_url = "https://mcp.example.com/mcp"
```

The agent's `mcp_servers` entry for this server must also use `https://mcp.example.com/mcp`.